**Porting note: from a Message Batches pager to a Managed Agents pager**

Developers who already page through Message Batches often try to reuse that helper for Claude Managed Agents (beta). The two use different cursor schemes, so the helper needs new field names.

| | Message Batches, Models, several Admin API endpoints | Most Managed Agents lists |
|---|---|---|
| Cursor sent in the request | `after_id` / `before_id` | `page` |
| Fields returned | `has_more`, `first_id`, `last_id` | `next_page` |

On the Managed Agents side, `page` accepts only an opaque cursor taken from an earlier response, either a `next_page` or a `prev_page` value. It is not a page number, and client code should not build one. The `limit` query parameter sets the most items that a single page may hold.

**Don't detect the scheme from `has_more`.** That boolean belongs to the `after_id` scheme, yet some `page`-scheme endpoints return it too, next to `next_page`. Seeing it in a response does not tell you which request parameter to send. Look up the exact pagination fields on the reference page of each endpoint.

**Consider deleting the helper.** Every Anthropic SDK ships an auto-paginating iterator that follows `next_page` for you. In Python and TypeScript, the list result itself is what you iterate. With `client` as a Python SDK client:

```python
for vault in client.beta.vaults.list():
    print(vault)
```

The other SDKs behave differently. In Go, for example, the plain result of `client.Beta.Vaults.List` covers one page only, and the iterator is reached through a separate method. A port that loops over the plain result will stop after the first page.